**"Bring your whiteboard lesson to life"**

"Bring your whiteboard lesson to life" is a task on Claude Academy for working through how to teach a concept with Claude sketching alongside. The visual streams in as part of the back-and-forth of the conversation. Its first role is as a thinking tool for the teacher's prep. It becomes a teaching tool if the teacher takes it further.